**Q: One of my machines runs an older Claude Code build. I added `"idleCompaction": false` to settings.json, but idle conversations still get summarized. What's going on?**

Check the version. The `idleCompaction` key requires Claude Code v2.1.290 or later, and earlier versions ignore it, so your `false` does nothing on them. To stop idle compaction (the summarizing of a long conversation you've stepped away from) on a version before v2.1.290, turn off `autoCompactEnabled`, the auto-compaction setting that idle compaction depends on. On v2.1.290 or later, the `"idleCompaction": false` you already wrote is the right control.